Lazy AI's accuracy in generating syntactically correct JavaScript code rose to 64% after the company integrated Claude 3.5 Sonnet, according to Anthropic's case study. Lazy AI is a platform on which users create web applications from conversational prompts, and the case study describes the higher JavaScript accuracy as providing a more reliable foundation for web applications.